**If I build a campaign with the Meta Ads by OG plugin, it goes live as soon as Claude creates it, right?**

No. According to its Claude marketplace listing, Meta Ads by OG: Facebook & Instagram Ads creates new campaigns in a paused state. The listing's exact wording is "New campaigns start paused, and account changes show a preview first." That sentence holds a second behavior too: when a change is going to be made to your Meta ad account, you see a preview of it beforehand. As for what you can build and adjust, the listing says the plugin lets you create campaigns, ad sets and ads from Claude, and manage budgets, audiences and creatives for Facebook Ads and Instagram ads.